January has arrived, and a landscaping company owner has paid a dozen freelancers through different apps with no clear idea where to start on their tax forms. The year-end 1099 worked example in the tax-season-organizer skill, part of Anthropic's Small Business plugin, lays out an order of work in four steps, using sample 2024 data.

First, contractor payments are pulled from all sources; in the example these are QuickBooks and PayPal. Second, the payments are aggregated and deduplicated by payee, so each person has one total. Third, the USD 600 threshold is applied to those totals, along with a check of whether a W-9 is on file for each contractor. Fourth, a 1099 prep list is delivered to the business owner, labeled for review by an accountant. Totals are combined before the threshold is tested, which catches contractors paid through more than one channel.